# Glossary: terms for reading a failed Claude API response

**Error body.** The JSON that the Claude API sends with any error. It has a top-level `"type": "error"`, an `error` object, and a `request_id`.

**`error.type` and `error.message`.** The two values that the `error` object always holds. The first names a category, such as `not_found_error`, and the second describes the failure in words.

**`request_id`.** An identifier such as `req_011CSHoEeqs5C35K2UUqR7Fy` that makes a failure easier to track and debug.

**Error code.** A narrower label at `error.details.error_code`, present on some errors only. It exists because one `type` can stand for several causes. On the Messages API, a 429 caused by the monthly spend cap looks like this:

```json
{
  "type": "error",
  "error": {
    "type": "rate_limit_error",
    "message": "You have reached your API usage limits: ...",
    "details": { "error_code": "enforced_spend_limit_reached" }
  },
  "request_id": "req_018EeWyXxfu5pfWkrYcMdjWG"
}
```

Claude Managed Agents and other APIs that return the same 429 leave the code out.

**`ErrorDetails`.** The API reference entry that lists every error code.

**Unrecognized value.** A code or `type` that your program has not met before. The set of codes can grow, and the API versioning policy allows new `type` values and expanded values inside the error objects. An error whose code is missing or unfamiliar should be handled by its `type` or HTTP status.

**`x-should-retry`.** A response header, `true` or `false`, that a Claude SDK obeys when deciding whether to send the request again.

**`retry-after`.** A response header that sets how long the SDK pauses before the next attempt. An application that calls the API without an SDK has to follow both headers in its own code, and it also needs backoff and a limit on retries.